**Phishing-resistant multi-factor authentication (Specialized Access)**

Phishing-resistant multi-factor authentication, as required for Specialized Access in Anthropic's Cyber Verification Program, means one of three methods: a FIDO2/WebAuthn security key, a passkey on the device or in a password manager, or a smartcard/PIV. The definition is consistent with the CISA fact sheet "Implementing Phishing-Resistant MFA" and NIST SP 800-63B-4. SMS, voice, emailed codes, authenticator-app codes, and push approvals do not qualify. Email magic-link sign-in must be disabled.